Usage limits on the Pro, Max, and Ultra plans also cover Anthropic's new proactive-agent app for as long as it is in research preview, and during that period the app comes included with those three plans. Anthropic's changelog set out this arrangement on October 21, 2026, in its announcement of Claude Duet.